**`karaoke` or `reels-pop` in QuickDesign subtitles: what does each look like, and what is each for?**

Both are presets of `quickdesign video subtitle`, the QuickDesign CLI's captioning command, and both use the center position.

The `karaoke` preset is bold white Montserrat at size 80 with a yellow highlight and 3 words per line. It is meant for music or lyric content.

The `reels-pop` preset is larger and louder: yellow Bebas Neue at size 110 in black weight, which is a font-weight setting and not a color. It has a red highlight, a 4 px black stroke outlining the letters, and 1 word per line. The quickdesign skill in anthropics/claude-plugins-community intends it for punchy, attention-grabbing hooks. Select either with `--style karaoke` or `--style reels-pop`.